The latest SDK version is the one to build on when you write an SDK worker (a worker made with the official SDK) for a self-hosted Claude Managed Agents server. Its worker holds any tool call that needs approval until the approval comes, and it never executes a call that a policy denies. Earlier SDK versions produce a worker without those checks, one that executes each tool call the moment it arrives.